**`persistSession` and `CLAUDE_CODE_SKIP_PROMPT_HISTORY` in the Claude Agent SDK**

`persistSession` is the TypeScript Claude Agent SDK option that, when set to `false`, skips the local transcript for a task. In Python, you get the same result by setting the `CLAUDE_CODE_SKIP_PROMPT_HISTORY` variable to `1` in the `env` option. Two caveats apply in both languages: you then can't resume the session (the agent's conversation history), and some session files are still saved to disk.

```typescript
query({
  prompt: "Analyze the auth module",
  options: { persistSession: false }
})
```